Each hackathon a university makerspace hosts leaves clutter in its Claude Console organization: extra workspaces, extra members, and the keys teams used to call Claude. A student developer has been cleaning up by hand and wants a script for both setup and cleanup.

The Admin API fits. Called with a Console Admin API key, a stored secret that belongs to the organization, it manages four things:

- members
- invites
- workspaces
- Developer API keys, the keys for APIs that call Claude, such as Messages

One part of her plan needs another credential. By default, sensitive actions such as inviting members can be performed only with a token with the `org:admin` scope. If the setup script invites participants, that step calls for the short-lived token instead of the key.